Some work repeats: the same standards apply each time, the same approach should be followed, and the same background has to be kept in mind. For recurring workflows like these, Claude offers a place to upload the context and write down the instructions, which Claude then follows in every chat started there. The feature is called Projects, and its instructions apply to each project chat.